**Q: We use a homegrown eval harness. My understanding is that the audit checklist in the `eval-audit-and-sweep` skill isn't tied to any particular framework. Is that correct, and what does it look at?**

That's correct. In this Claude Code skill from Anthropic's "Picking the Right Model" workshop, `references/audit.md` is a framework-agnostic checklist of common "gotchas." It covers four areas: task design, harness design, metrics hygiene, and grader design. The grader area includes LLM-judge biases, the biases that can show up when a model does the grading. According to the workshop README, problems like these quietly erode an eval's ability to give a high-signal verdict on which model is actually better for your use case.